**When does my tool loop stop?**

*I'm hand-writing the loop around the Claude Messages API, sending tool results back as Claude requests them. What should the exit condition be?*

Branch on the response's `stop_reason` field, because it drives the loop. A value of `tool_use` means Claude has called a tool, so another request is needed, one that carries the tool's result. A value of `end_turn` ends the loop. In an exchange with a single weather lookup, the first response stops with `tool_use` and the second stops with `end_turn`.

Those two values are not the complete list. The Messages API has other stop reasons as well, so a response that isn't `tool_use` is not automatically `end_turn`.